**SSH setting after the Claude Science move**

An organization's **SSH** setting from the standalone Claude Science app carries over to Claude Science in Claude wherever SSH is available. The setting is all that transfers: members have to connect each machine again. **SSH** is independent of **Remote Control**, which has its own setting, so an admin can keep **Remote Control** off while still allowing members to use SSH.